The AskUserQuestion HTML previews demo for the Claude Agent SDK (TypeScript) runs a branding assistant. It is one-shot: a single prompt goes in, Claude asks its clarifying questions, and the run ends after Claude presents a final plan. Decisions such as color palette, typography and vibe come up one at a time, with options rendered as live HTML mockups. Clicking a card selects that option, and the user can type a free-text answer when none fit.